**Remote and background work in a HIPAA-configured Claude Enterprise organization**

A member who wants to pick up a local Claude Code session from a phone, hand tasks to a background Cowork agent, let a cloud session reach files on a linked computer, or send someone a link to a session cannot do so under the HIPAA configuration. Claude Enterprise organizations apply that setting to cover local Claude Code and Cowork under Anthropic's Business Associate Agreement (BAA). The features it makes unavailable here are Claude Code Remote Control, Dispatch, computer access and session sharing links, and no Owner setting enables them.